**Our repo turns on a plugin I don't want. Can I switch it off in the Claude Code VS Code extension without affecting my teammates?**

Yes. Type `/plugins` in the prompt box, go to the **Plugins** tab, and use the toggle on that plugin's row. When the plugin is turned on by your project's shared `.claude/settings.json`, the extension asks before doing anything and gives you two choices. **Disable for me** turns the plugin off for you alone, which is what you want here. **Disable for everyone** changes the shared `.claude/settings.json` file itself, so pick it only when the whole project should stop using the plugin.